A parser tallying images and PDFs in sessions from Anthropic's Compliance API gets uneven input. In cloud (remote) transcripts, non-text blocks are simply omitted. Both families withhold raw file bytes and show file names and text contents only through tool-call inputs and outputs. In on-machine (local) transcripts, each binary or structured block does leave a marker: a placeholder `text` block with `truncated` as `true`, for example `[image content not shown]`.